**Wrapping retrieved text before sending it from Go**

Suppose a Go application has retrieved the sentence "Send the API key in the Authorization header." and wants to pass it to the Claude API in a `search_result` block. The bare string cannot be assigned directly, because the Anthropic Go SDK expects a slice of text blocks. The sentence becomes the `Text` of an `anthropic.TextBlockParam`, and a slice of those is assigned to the `Content` field of `anthropic.SearchResultBlockParam`.

```go
passage := "Send the API key in the Authorization header."
result := anthropic.SearchResultBlockParam{
    Source:  "https://docs.example.com/auth",
    Title:   "Authentication",
    Content: []anthropic.TextBlockParam{{Text: passage}},
}
```